**Q: I've been burned by generated charts with overlapping labels. My understanding is that the claude-tag-data-viz graphing skill makes Claude check the image before sending it. Is that so?**

Yes, that check is the last of four steps in the graphing skill of Anthropic's claude-tag-data-viz plugin. The skill tells Claude to render the chart, read the PNG back and look at it before handing it over. It lists four things to confirm: the labels are legible, nothing overlaps, the colors can be told apart, and the story of the data is actually visible. When something falls short, the instruction is "Fix and re-render until it is right."